**Case study: two tags, two paths**

Tomás, a developer in a Claude Enterprise organization, must label the claude.ai project Hiring plans with `cost_code` `CC-2075` and `team` `people`. These labels are project tags (beta), each made of a tag key and a value, and reports group usage and cost by them.

He first checks what the Admin API route depends on. His organization has access to project tags, and an organization owner has already created both tag keys. His requests will carry `ce-project-tags-2026-10-09` in the beta header. The remaining item is an Enterprise Admin API key, which the primary owner creates in claude.ai within the organization that holds the projects. Knowing that scopes are fixed once the key exists, Tomás asks for `read:project_tags` (for `GET`), `write:project_tags` (for `POST`) and `read:analytics`, the last because he intends to get project IDs from the Analytics API.

Tagging then runs in four steps: look up the tag key, add the value if the key needs it, find the project's ID, and set the tag. The lookup shows that the two keys diverge at step two.

- `cost_code` has `allow_any_value: false`, which claude.ai shows as **Predefined values only**. `CC-2075` isn't on its list yet, so Tomás adds it before going further.
- `team` has `allow_any_value: true`, shown as **Any value**. He skips the list step, since `people` is a valid value and isn't archived. An archived value would be excluded even under this setting.

With the project's ID in hand, he sets both tags. Reports count the project's usage under `CC-2075` and `people` from that time on.